**We've run a harness based on cwc-long-running-agents for a while. My sense is we should revisit `CLAUDE.md` whenever a new model ships. Does the repo agree?**

Yes. The README of anthropics/cwc-long-running-agents calls the agent-maintained handoff, where the agent keeps its own progress notes and commits for the next session, "the layer most sensitive to model capability." Its reasoning, stated without naming specific versions, is that "newer models drift less and self-scope better." It therefore advises re-evaluating how much of `CLAUDE.md`, the file behind the handoff convention, you still need after each model release.

The method appears as a pattern named "Re-simplify on model upgrades": after each model release, comment out harness pieces one at a time and see what is still load-bearing.